# Code review: resource limits on a `--capacity 4` Claude Code runner

**Context.** A pull request adds limits to a runner in a Claude Code self-hosted environment (public beta on Team and Enterprise plans). The deployment came from Anthropic's Kubernetes recipe, which, like the Docker Compose recipe, runs `--capacity 4` (up to four concurrent sessions) with no CPU or memory limits. The change adds this block and proposes a `ulimit -v` line in the wrapper script to contain each session's memory.

```yaml
resources:
  requests:
    cpu: "2"
    memory: 4Gi
  limits:
    cpu: "4"
    memory: 4Gi
```

**Comment 1: the numbers are for one session.** This block is the suggested starting point for a single session. Four sessions, idle ones included, can be in this container together, so at this capacity each value must be multiplied by four: a request of 8 CPUs, a limit of 16 CPUs, and 16 GiB for both memory values.

**Comment 2: drop the `ulimit -v` line.** The kernel applies that value to each process separately, so it cannot cap a session's total memory.

**Comment 3: a kubelet setting won't help.** Neither value of `singleProcessOOMKill` separates the sessions on Kubernetes.

**Comment 4: consider changing the capacity instead.** Even at 16 GiB, the four sessions share one limit. When they reach it, the kernel doesn't choose by session which processes to kill, so one session's memory use can end the other three. If the goal is to contain each session, run each runner at `--capacity 1` under its own memory limit, set to one session's memory. The kernel kills processes only inside the container that hit its limit, and the block above then fits as a starting point.